Does an application have to do anything to get multiple tool calls in one Claude response? On Claude 4 and later models it does not, because they go parallel by default when the request gains from using several tools. If more parallel calls are wanted, on those models or any other Claude model, the way to make them likelier is targeted prompting. Two places can carry it: the system prompt and individual user messages.